Every page fetch started failing, on every site, right after a team lead added a rule blocking a single domain. The team uses Claude Desktop on third-party (3P) with Web Fetch routed through its own MCP server by `replacesBuiltinTools` in `managedMcpServers`, and the new deny rule reads:

```
WebFetch(domain:example.com)
```

Claude Code permission rules for `WebFetch` still apply when your server does the fetching. Once a deny or ask rule names a site, every fetch fails unless the server's tool reports where the page finally came from. The developer who owns the server changes the tool so that, besides returning the page as text, it returns the page's final address as `destination_url` in its structured content. The site rule can then stay in place.